Claude Code tasks produce a few categories of tokens, listed in Lydia Hallie's July 7, 2026 claude.com article. Thinking is the reasoning that streams before and between actions. Tool calls are structured blocks naming a tool like Read or Edit and its arguments, which Claude Code parses and executes. Text to the user covers the plan, progress updates and the final summary. All three are ordinary output tokens from the same generation loop, billed at the same rate, and thinking tokens stay in context for the rest of that turn.